**Claude Sonnet 5.5 as the judge for End-to-End Accuracy**

Claude Sonnet 5.5 serves as the LLM-as-judge in the Claude Cookbook's retrieval augmented generation (RAG) guide. LLM-as-judge means that a language model does the grading. For each test item, Claude Sonnet 5.5 decides whether the generated answer is correct based on the question and the ground truth answer, and those verdicts produce End-to-End Accuracy. The headline numbers reported in the guide came from a recorded run that used Claude 3.5 Sonnet as the judge, so absolute values are expected to differ on current models.